**Spot the bug: three comments and calls in a Claude Admin API script**

The Python fragment below works on one workspace through the Admin API. Each numbered block holds one mistake. Find them before reading the answers.

```python
import anthropic

client = anthropic.Anthropic()
ws = "wrkspc_01JwQvzr7rXLA5AGx3HKfFUJ"

# 1. Sample the first ten members only
for member in client.organization.workspaces.members.list(ws, limit=10):
    print(f"{member.user_id}: {member.workspace_role}")

# 2. Make one member a workspace admin
client.organization.workspaces.members.update(
    ws, user_id="user_01WxYzAbCdEfGhJkMnPqRsTu", workspace_role="workspace_admin"
)

# 3. Show every key that might work in this workspace
for api_key in client.organization.api_keys.list(limit=10, workspace_id=ws):
    print(api_key.id)
```

**Block 1.** The call is a correct way to see who has access to a workspace and at which level, through `user_id` and `workspace_role`. The comment is false: `limit` is a page size, and the loop keeps requesting pages until it has covered all members. That holds for `users.list`, `invites.list` and `api_keys.list` as well.

**Block 2.** The author copied the argument order of `list` and `add`. `update` expects the user first:

```python
client.organization.workspaces.members.update(
    "user_01WxYzAbCdEfGhJkMnPqRsTu", workspace_id=ws, workspace_role="workspace_admin"
)
```

In a Claude Console organization, this change sends an access token from `ANTHROPIC_AUTH_TOKEN`, with `ANTHROPIC_API_KEY` unset.

**Block 3.** A key scoped to the organization can work in several workspaces, yet no `workspace_id` filter returns it, and the default workspace's ID brings back only keys scoped to that workspace. Dropping the argument lists every Developer API key that the script's credential can list, organization-scoped keys included.